**What Miggo's listing says users can do**

Miggo, the MCP (Model Context Protocol) server that connects Claude to a Miggo security environment, is meant to be used through natural language. Its Claude marketplace listing names four jobs that users can do this way: assess risk, investigate threats, onboard security teams and prioritize remediation. The listing says this work can span the user's entire environment.